**Q: Two small things: the "N MCP servers need authentication" notice stopped showing at every launch, and my MEMORY.md warning got more detailed. Intentional?**

Yes, both came in Claude Code 2.1.268, released September 10, 2026. The startup notice "N MCP servers need authentication" was changed to announce each server once rather than at every launch. Because of that, a quiet startup doesn't prove that a server has been authenticated; it may simply have been announced already. The MEMORY.md truncation warning was improved to say how many lines were cut and where the cut starts, which shows you which part of the file is being dropped.